Live coding sessions, customer deep-dives, and hands-on tutorials were the formats Anthropic used to present its developer conference material in San Francisco in 2026. The subjects covered a wide span, with prompting and model selection at one end and architecting skills and scaling AI-native engineering teams at the other. The event was Code w/ Claude SF 2026, which Anthropic recapped on May 12, 2026.